**Writing exercise: one well-described ticket tool**

A support team building on Claude Managed Agents (beta) with `claude-opus-5-6` drafts three custom tools, `open`, `comment` and `close`, each described in four words. Custom tools are the ones the team's application executes when the agent requests them. The exercise is to rewrite the draft.

First, reduce the count. Related operations belong in a single tool with an `action` parameter, the way `create_pr`, `review_pr` and `merge_pr` collapse into one, because fewer and more capable tools leave less ambiguity at selection time. Second, name the resource. The agent also reaches a database and file storage, so prefixes in the style of `db_query` and `storage_read` keep names distinct as the library grows.

Third, spend most of the effort on `description`, by far the most important factor in tool performance. Three to four sentences is the target, and complex tools deserve more.

```json
{
  "type": "custom",
  "name": "ticket_manage",
  "description": "Opens, comments on, or closes a support ticket. Use it when a ticket must change; do not use it to look up customer records. Set action to open, comment, or close, and pass ticket_id for comment and close. Closed tickets cannot be reopened with this tool.",
  "input_schema": {
    "type": "object",
    "properties": {
      "action": {"type": "string", "description": "open, comment, or close"},
      "ticket_id": {"type": "string", "description": "UUID of the ticket"}
    },
    "required": ["action"]
  }
}
```

Each sentence has a job. The first says what the tool does, the second when to use it and when to avoid it, the third what the parameters mean and how they alter behavior, and the fourth a limitation. That added context is what improves the agent's judgment of when and how to call the tool.